The highest-risk configuration in Claude for Manufacturing, by the plugin's own account, is time. Setup has to establish the timezone of each data source and whether its timestamps are zone-aware or naive. After that it captures how shifts run, where the production day starts, how work crossing midnight is attributed, and what counts as planned production time. These questions make up the time interview, Step 4 of the `onboarding` skill, whose complete procedure is written in `reference/time-config.md`.